`ListConnectors`, the connector registry tool, is treated with caution in the portfolio-rebalance-review skill of Anthropic's Claude for Financial Advisors plugin. The skill states that the tool can answer "No installed connectors found" even in a session with several live, working connectors, and that in some clients it renders a user-facing card rather than returning data at all. It can therefore explain why a system is missing, but it never establishes that one is. An empty result is to be read as unknown, never as "nothing is connected".